Reusing one Amazon S3 bucket for two EFS setups is ruled out when one of them is on Amazon Bedrock. An organization that connects a bucket in the Claude Console for Sealed Safety Data keeps that bucket out of its Enterprise Frontier Safeguards setup on Amazon Bedrock. The restriction applies to the bucket created for customer-owned storage, the beta EFS feature on Claude Platform that stores the data in your own cloud account.